**Q: Where do I see how much I'm spending on the Claude API?**

Use the Cost page in the Claude Console, at `platform.claude.com/spending/cost`. That's the place to track your API spend, and it's useful alongside Claude's pricing when you're trying to make the monthly credits from a Claude Max, Ultra, or Team plan last. The credits themselves are shown elsewhere: their amount and expiry date are listed under **Promotional credits** on the Console Billing page, `platform.claude.com/spending/billing`. Go to Cost to follow spending, and to Billing to check included credits, purchase more, or turn on auto-reload.